**`workflow_run.status_running` and interrupted runs**

`workflow_run.status_running` is the event a Claude Managed Agents (beta) workflow run gets when a budget update resumes it after the session's spend cap paused it. A run that an interrupt paused does not get this event from the update and stays paused. That holds even when the `user.interrupt` was sent while the session was already at its budget. Continuing such a run takes two steps in order: change or remove the session's budget, then send a `user.message` asking the agent to continue its runs.